On a whiteboard sketch for a karaoke-queue app, the box for each agent run on the team's GitHub code is labeled "throwaway: gone when finished." The developer drew it like a function call that returns and leaves nothing behind.

The label is wrong for Claude Managed Agents (beta). Sessions are stateful resources, including those with a mounted `github_repository`, and their transcripts persist until you delete them. If the team wants old runs gone, its design needs a step that deletes them.

On data retention, Managed Agents is not eligible for zero data retention (ZDR). A single exception exists: self-hosted Managed Agents under Legacy ZDR. Outside that arrangement, the sketch should show each session as stored state whose transcript stays until the team removes it.